The offline installer for Claude Desktop on third-party (3P) installs the app on networks that can't reach `downloads.claude.ai`. It is a separate package from the standard installer, which depends on that host for some components. Besides new installations, the offline package has a second use: on Windows or Linux, an administrator can replace an existing standard package with it.